**Will an agent get `bash` and the file tools automatically if I only list a weather function? Python example, please.**

No. In Claude Managed Agents (beta), the built-in tools come with the `agent_toolset_20260401` entry in `tools`. Leave that entry out and the agent has only what you list. This Python SDK call creates an agent on `claude-opus-5-6` whose single tool is the custom `get_weather`:

```python
agent = client.beta.agents.create(
    name="Weather Agent",
    model="claude-opus-5-6",
    tools=[
        {
            "type": "custom",
            "name": "get_weather",
            "description": "Get current weather for a location",
            "input_schema": {
                "type": "object",
                "properties": {
                    "location": {"type": "string", "description": "City name"},
                },
                "required": ["location"],
            },
        },
    ],
)
```

The `"custom"` type marks a tool that your own code runs. Its schema takes one required string, `location`, described as a city name.